**Two ways a session ends up permanently uncapped**

A Claude Managed Agents (beta) session has no route to a spending cap in two cases. In the first, it was created with no cap, and adding one afterward is not possible. In the second, it had a cap that was later removed, and the session cannot take a replacement. Avoiding both cases means including a session budget at creation for each session and changing that cap, when needed, instead of removing it.